**Setting up a Claude Connector**

A Claude Connector is a pre-built integration, based on the Model Context Protocol (MCP), that links Claude to an app such as Notion, Linear or Sentry. According to Anthropic's October 31, 2025 article on MCP, each connector takes just a few seconds to configure. Once configured, it becomes part of Claude's working context, so Claude can draw on that tool during a task.